Python developers who already have typed functions can offer them to Claude as tools without writing JSON schemas or a loop. Each function gets a decorator, the list is handed to a beta-namespace SDK method along with `model`, `max_tokens` and `messages`, and one last call waits for the finished answer. The three names are `@beta_tool`, `client.beta.messages.tool_runner()` and `.until_done()`, together forming the Claude API tool runner pattern.

```python
import json
import anthropic
from anthropic import beta_tool

client = anthropic.Anthropic()

@beta_tool
def create_calendar_event(title: str, start: str, end: str) -> str:
    """Create a calendar event.

    Args:
        title: Event title.
        start: Start time in ISO 8601 format.
        end: End time in ISO 8601 format.
    """
    return json.dumps({"event_id": "evt_123", "status": "created", "title": title})

final_message = client.beta.messages.tool_runner(
    model="claude-opus-5-6",
    max_tokens=1024,
    tools=[create_calendar_event],
    messages=[{"role": "user", "content": "Book a one-hour review on March 30, 2026 at 10am."}],
).until_done()

for block in final_message.content:
    if block.type == "text":
        print(block.text)
```